Mirela runs a two-person bookkeeping practice and has spent a month pasting the same instructions into Claude every time she prepares a client summary. A colleague told her that Anthropic had written something about packaging such routines, and she wanted to know what it was and whether it went beyond the basics.

The document is "A complete guide to building skills for Claude," which Anthropic published on January 29, 2026 as a download linked from its announcement on claude.com. A skill is a way to teach Claude a workflow once so that it applies it consistently. The guide covers three stages: how to build skills, how to test them, and how to distribute them. It addresses standalone workflows like Mirela's as well as skills that enhance MCP integrations.